**What does "server tool" mean in the Claude API? I keep seeing the term next to web search.**

A server tool is a tool that Anthropic runs, so your application never executes the call. Web search and web fetch are two examples. The contrasting term is client tool, which covers any tool that your own code runs.

The server tools on the Claude API have five mechanics in common: the `server_tool_use` block that records a call in Claude's response, continuing a turn after the `pause_turn` stop reason, turns where Claude mixes server tools with client tools, Zero Data Retention (ZDR) eligibility, and domain filtering. Logic you write for these shared behaviors, such as continuing a paused turn, carries over from one server tool to another.